**One bad worker brought down the whole batch**

An insurance startup has an agent extract fields from hundreds of claim forms. A batch died with `program_error`, and the developer assumes the generated code had a bug.

That is one possibility among several. In Claude Managed Agents (beta), a workflow is a program the agent writes to run many agents in session threads, and a workflow run is its execution. A run ends with `program_error` when the workflow's code failed, or when it broke a rule for workflows other than a limit. The same type appears when one of the run's threads failed or couldn't be created and the workflow let that end the run.

To narrow it down, log the error's `message` and read the events of the run's threads. You can also guide the agent on what a run should do when an agent fails.